The MCP Apps API documentation, published at https://apps.extensions.modelcontextprotocol.io/api/, is the full SDK reference for MCP Apps, the Model Context Protocol (MCP) extension for interactive UI applications. It gives developers the API details they need while building an app. The TypeScript `App` class from `@modelcontextprotocol/ext-apps`, which an app's UI uses to communicate with its host, is documented there, including its methods for logging, opening URLs and updating the model's context with structured data.